**`WebFetch` tool in the TypeScript Agent SDK**

`WebFetch` fetches content from a URL and processes it with an AI model. `WebFetchInput` requires two strings, `url` and `prompt`. The optional `offset` is the number of characters to skip from the start of the page, and Claude sets it to keep reading a long page. `offset` requires Agent SDK v0.3.290 or later.

```typescript
type WebFetchInput = {
  url: string;
  prompt: string;
  offset?: number;
};
```